A three-person team builds an internal tool that reviews construction bids. Their organization has a legacy zero data retention (Legacy ZDR) arrangement, but no Anthropic account team is assigned to them, so they have nobody to ask whether Claude Opus 5.6 is covered.

Organizations in this position apply in the Verification Portal. The exception is an organization that already qualifies for Enterprise Frontier Safeguards, which doesn't need to apply.

Submitting the application changes nothing by itself. Anthropic doesn't approve every applicant, and for a team that needs to apply, the existing arrangement covers Claude Opus 5.6 only after approval. If they want the model sooner, they can enable 30-day retention for one workspace on the Claude Console's Data retention page. That setting covers the workspace's requests to every model, while the organization's other workspaces keep Legacy ZDR.